A newly hired account executive receives a briefing full of company names linked to her prospect and asks a colleague what she is supposed to do with them.

In the Sales/BD (business development) template of the S&P Global plugin's tear-sheet skill, each of the four lists under Key Relationships & Ecosystem has its own sales purpose. Customers are who the prospect sells to, and they reveal its go-to-market and any shared target customers. Vendors / Technology are what it buys, which identifies displacement or integration opportunities. Partners are who it works with, pointing to co-sell angles and mutual connections. Competitors are who it competes against, and they supply positioning context.

To see whether her product might replace or plug into something the prospect already pays for, she would read the Vendors / Technology list. For a mutual connection, she would turn to Partners.